**What is the Commercial Legal plugin for Claude, and which contracts does it look at?**

Commercial Legal is a plugin listed in the Claude marketplace on claude.com. It reviews three kinds of documents: vendor agreements, NDAs (non-disclosure agreements) and SaaS subscriptions. Each review is done against your team's playbook, meaning the set of contract positions your team works from. The Commercial Legal listing covers both sides of a deal, so the playbook can be a sales-side playbook or a purchasing-side playbook. A team buying software would have a SaaS subscription checked against its purchasing-side positions, while a team that sells would use its sales-side ones.